**The table of activity IDs we use to dedupe Security posture events keeps growing. When is it safe to prune?**

Tie pruning to your daily re-read, the once-a-day pass over the Compliance API Activity Feed with a 15-day look-back window. Record the start time of each daily re-read that completes. A re-read that fails partway does not get recorded.

Then delete a stored activity `id` only if you stored it more than 16 days before the latest recorded start. Two details are easy to get wrong. The age is counted from when you stored the `id`, not from the activity's `created_at`. The reference point is the latest recorded start, not the current time, so the cutoff doesn't move forward while daily re-reads are failing.